Scientists at an environmental consultancy report that their research tools are missing in Claude. Their admin is puzzled, because she enabled the desktop research app for the organization months ago.

Having the standalone Claude Science app turned on doesn't turn on Claude Science (beta) in Claude. Once Claude Science is available for her organization, and with **Chat and Cowork unified** on, she goes to **Organization settings > Claude Science**, selects **Set up**, and follows the steps. This is needed even though member access to the standalone app ended on December 16, 2026 (January 8, 2027 for Enterprise).

One choice in **Set up** deserves attention. Network access there applies to the whole organization, not only to the scientists, and it usually starts on. She should check that setting before finishing.